**I've run Claude API traffic for a while, and I assumed that staying under our rate limits means we can't get a 429. Still true?**

No, not for an organization that ramp limits have reached. The Claude API enforces ramp limits, which cap how quickly an organization's token usage on a model can grow, and they are separate from rate limits. After a sharp jump in traffic, a request can come back with a 429 `rate_limit_error` even though the organization is under its rate limits. On the Messages API you can recognize this case because `error.details.error_code` is set to `ramp_limit_exceeded`. Anthropic's changelog entry "Claude API adds ramp limits" described the limits as rolling out to Claude API organizations.